# Incident review: the request that lost its token

**Background.** A batch job used the Python `anthropic` SDK v1 with both `ANTHROPIC_API_KEY` and `ANTHROPIC_AUTH_TOKEN` in its environment. To authenticate with the token alone, each call passed `extra_headers={"X-Api-Key": omit}`.

**First attempt.** While upgrading to SDK v2, which uses Claude API version `2026-10-21`, an engineer renamed the header to `extra_headers={"Authorization": omit}`. Requests then left with no credential. The API key and the authentication token now both travel in `Authorization`, so removing that header drops whichever one the client holds.

**Second attempt.** The engineer deleted the override. Requests then carried the API key. A client keeps a single credential, and when code supplies none it follows the credential precedence order. With both variables set, the key wins, and the Python v2 client logs a warning once, as the TypeScript v1 client does.

**Resolution.** The override stayed deleted, and the token became the client's one credential:

```python
client = Anthropic(auth_token=token)
```

**Finding for other services.** In Python, TypeScript, Go, PHP and Ruby, code that stripped `X-Api-Key` so that only a token went out should be deleted, not rewritten. The rename is correct only when the goal is to keep the key off a request, because removing `X-Api-Key` no longer achieves that:

| SDK | How to drop the credential from one request |
|---|---|
| Python | `extra_headers={"Authorization": omit}` |
| Go | `option.WithHeaderDel("Authorization")` |
| PHP | `Authorization` set to `null` in `extraHeaders`, or removed in a middleware for the whole client |
| Ruby | `"authorization"` set to `nil` in `extra_headers:` |